`new_context`, `system_reminders`, `system_prompt_preview`, `user_system_prompt`, `tool_input` and `response.model_output` are content-bearing attributes in Claude Code's OpenTelemetry traces (beta). Claude Code emits them only when detailed beta tracing is active, which requires `ENABLE_BETA_TRACING_DETAILED=1` and `BETA_TRACING_ENDPOINT`, plus organization allowlisting for interactive CLI sessions. Each attribute also needs a gating variable: `OTEL_LOG_USER_PROMPTS`, `OTEL_LOG_TOOL_CONTENT` or `OTEL_LOG_TOOL_DETAILS`, depending on the attribute and span. They fall outside the stable span schema, and any value longer than the content limit (60 KB by default) is truncated. Detailed beta tracing is for debugging, not production.